Before approving a design recommendation, an engineering director wants to know how much of it rests on hard results and how much on people's opinions. The trade-study-report skill in the Claude for Manufacturing plugin answers this by giving every score one of three bases, shown per cell and counted in the memo header. `analysis` marks a result from simulation, test or the manifest's `analysis_results`, such as FEA deflection of 0.12 mm. `estimate` marks a value computed from model values by a stated formula, with its inputs, such as stiffness scaled as t³ from `wall_thickness`. `judgment` marks a person's rating, such as machinability 3 of 5 from J. Okafor. The director can read the header counts first, then check the label on any individual cell.